Mutiny's creative evaluation, the part of its internal benchmark that judges the design of AI-generated sales assets, scored outputs on several axes. These were brand alignment, typography, color usage, imagery, layout, and whether the output avoided common design tropes. The team uses vision capabilities to measure brand quality across these axes, and Anthropic's case study reports that Mutiny still relies on the process as it iterates.